An outfit-styling app on Claude Fable 5.2 cannot send more than 30 user photos per request, a limit its team has to live with. Past that point it removes the oldest photo whenever a new one arrives, so the history is edited again and again.

With preserved thinking on the Claude API, each removal changes an earlier turn and costs the reasoning after it. The damage can be made rarer, though not eliminated.

The app should strip down to the cap minus a headroom. With a headroom of 10, crossing 30 drops the count to 20, and the next crossing waits for another batch of uploads instead of firing on every request. What gets stripped must be a deterministic function of the append-only history. The team should state plainly that every crossing remains an edit that loses later reasoning.